**My precedent deals are a mixed bag. What should I adjust their multiples for?**

Five factors are worth considering, according to the valuation-methodologies reference of the initiating-coverage skill in the equity-research plugin of Anthropic's anthropics/financial-services repository:

- **Market conditions**: whether the market was bull or bear, and the level of M&A activity.
- **Deal structure**: whether the acquirer was a strategic or a financial buyer.
- **Synergies**: transactions with high synergies command premiums.
- **Competitive dynamics**: whether there was a single bidder or multiple bidders.
- **Time value**: older transactions are less relevant.

These apply to precedent transaction multiples, the ratios such as EV/EBITDA that are calculated from prices paid for similar companies in M&A deals. The reference frames them as things to consider adjusting for.